**A template for branching on batch entries**

*Could somebody show me a complete `case` statement for Claude Message Batch output in Ruby? I keep guessing which field to read in each branch.*

Take `entry.result` and switch on its `type`, which the Claude Ruby SDK returns as a Symbol:

```ruby
result = entry.result
case result.type
when :succeeded
  puts "[#{entry.custom_id}] #{result.message.stop_reason}"
when :errored
  puts "[#{entry.custom_id}] #{result.error.error.type}"
else # :canceled or :expired
  puts "[#{entry.custom_id}] #{result.type}"
end
```

For `:succeeded`, the reply is in `result.message`. Check its `stop_reason`, since refused and cut-off replies land in this branch as well. For `:errored`, the error type is at `result.error.error.type`, with `error` written twice. The `else` branch catches the two remaining types, `:canceled` and `:expired`. Each `entry` comes from `client.messages.batches.results_streaming(batch.id)`.